# Text-to-SQL at Snowflake: The Problem and the Role of Claude

SQL is the language used to query databases, and text-to-SQL is the task of turning a request written in ordinary language into a SQL query. Anthropic's customer case study on Snowflake treats this task as a response to a common bottleneck in large organizations.

Enterprises collect massive amounts of data, but getting insights out of it often demands specialized SQL expertise and complex technical workflows. Many data teams face mounting backlogs, since they may spend days writing queries for basic analytics requests. Business users wait in the meantime. Snowflake recognized that building AI into its platform could allow people to explore data in natural language, while helping customers maintain the security and governance standards they require.

Snowflake evaluated multiple AI models and then integrated Claude into Cortex Analyst, choosing it for its performance in reasoning and coding. With Cortex Analyst, Snowflake's customers can do three things that bear directly on the backlog:

- convert natural language queries to SQL on complex databases;
- obtain real-time insights from both structured and unstructured data;
- run conversational analytics at enterprise scale, with governance controls built in.

The case study reports that, with Claude, Snowflake enables greater than 90% accuracy on complex text-to-SQL tasks. That figure comes with a condition: it is based on internal benchmarks. The case study attaches the number to Claude without naming a model version for it.